A help desk supervisor wants a dashboard of every meeting room system in the company: where each one is, how it is configured and what equipment it has. The dashboard is for viewing only.

Zoom's classic OAuth scope `room:read:admin` suits it. This named permission is described as "View all users' Zoom Rooms information" in the classic scopes reference bundled with the Zoom plugin's oauth skill in anthropics/knowledge-work-plugins, and every API associated with it is a Get or List operation. Examples include:

- List Zoom Rooms and Get Zoom Room profile
- Get Zoom Room settings
- List Zoom Room locations
- List Zoom Room devices and List device profiles
- List Digital Signage content items and List Digital Signage library playlists
- Get Zoom Rooms virtual controller URL

Nothing in that list adds, updates or deletes a room.